**`uv` setup commands for the Python MCP client project**

`uv` creates the project, the virtual environment and the dependency list for the Python chatbot client in the Model Context Protocol (MCP) tutorial "Build an MCP client". On macOS or Linux, the full sequence is:

```bash
uv init mcp-client
cd mcp-client
uv venv
source .venv/bin/activate
uv add mcp anthropic python-dotenv
touch client.py
```

Windows changes two lines. The virtual environment is activated with `.venv\Scripts\activate`, and the main file is created with `new-item client.py`. The other four commands are identical on all three systems.